`client.Beta.Organization` is the C# SDK's entry point to the Claude Admin API, and every accessor along the chain is PascalCase. Listing an Anthropic organization's members with a limit of 10 is written as:

```csharp
client.Beta.Organization.Users.List(new() { Limit = 10 })
```

With `page` holding the page that this list call returns, an asynchronous loop covers all pages:

```csharp
await foreach (var u in page.Paginate()) { /* ... */ }
```